The Living Documents Protocol of Skill 9, the Meta-Framework of the scientific-problem-selection skill in the bio-research plugin of Anthropic's knowledge-work-plugins repository, is a schedule for keeping project planning files up to date. Beyond its monthly and quarterly routines, it has an annual step with four tasks: complete a workflow review, consider new projects through fresh Skill 1 ideation, archive old project documents, and extract lessons learned.